Anthropic's Enterprise AI Transformation Guide argues that scaling AI demands more than replicating whatever worked in the pilots. In the guide's view, capability has to be built across every level of the organization. It asks companies to think of training as a strategic opportunity to upskill the workforce for an AI-augmented future, and not as checkbox compliance.